**Review under invoiced billing: skipped at both points**

Anthropic's review normally covers a Linked billing app at publication and can cover a change to a live app, and the Claude Console shows **In review** while it runs. With invoiced billing, where Anthropic invoices the organization for API usage and the organization buys no prepaid credits, neither review happens. Publishing makes the app live at once, and later changes to the live app save without being reviewed. Linked billing is part of the Claude Platform OAuth beta.